**Debugging a 400 that only appears on continued conversations with thinking**

*Fresh chats work. Resumed ones, where we send Claude's thinking blocks back, sometimes fail after a deploy. Any leads?*

Check whether the deploy changed your tool definitions or system prompt, or whether your code rewrites earlier messages. On Claude models with preserved thinking, editing the tools, the system prompt, or an earlier message can make a request that passes thinking blocks back return a 400 error. On those models, such an edit risks more than a prompt cache miss.

Keep each conversation's tools, system prompt and history as first sent. To change instructions on a supported model, append a mid-conversation system message (`{"role": "system"}`). Tool changes go in a `tool_addition` block, which needs the `inline-tools-2026-09-15` beta header and a platform that accepts it.